At a portfolio company whose revenue is project-based, first drafts of RFPs and proposals are a big AI lever. Other front-office candidates are sales call summaries with CRM hygiene, support ticket triage with first-response drafting, and quoting for configured or complex products. Operations opportunities depend on the sector: SOP and quality documentation generation, scheduling and dispatch (field services, logistics), and code generation and review (software companies). Claude is directed to look for these patterns by the `ai-readiness` skill in Anthropic's anthropics/financial-services repository.